# Where fast mode behaves differently: platforms, exceptions and exclusions

Fast mode runs a Claude model with a faster inference configuration, and most Messages API callers turn it on with `speed: "fast"`. Several of its rules depend on where the request is sent.

Price authority is one such rule. Claude Fable 5.2 and Claude Mythos 5.2 both cost $16 USD per million input tokens and $80 USD per million output tokens in fast mode. On Claude Models on Google Cloud (Google managed), though, the fast mode price comes from Google Cloud. Even a listed rate may not be final, since the data residency multiplier and prompt caching multipliers stack on top of fast mode prices.

Error handling for unsupported models also varies. As a rule, a model without fast mode answers `speed: "fast"` with an error. Claude Opus 4.6 is the exception: with the `fast-mode-2026-02-01` beta header, the request completes at standard speed and the response's `usage.speed` field reads `"standard"`. Claude Models on Google Cloud (Anthropic managed) does not honor that exception and returns a `400` error whether or not the header is present.

Claude in Microsoft Foundry moves the choice of speed out of the request and into the deployment. A fast request goes to a deployment of a model such as `claude-fable-5-2-fast`, with `speed` omitted. Consequently, an application that wants standard speed after a rate limit error has no parameter to remove, and it retries on a deployment of the standard model.

Two exclusions remain. The Batch API does not offer fast mode, and fast mode is unavailable with a Priority Tier commitment.